Front-desk staff at a hotel chain ask a Go chatbot about open maintenance requests. The MCP server behind it offers many tools, but this bot should only search. So far the developer has relied on a prompt line asking Claude to ignore the others.

The MCP connector (beta) on the Claude API supports an allowlist mode, in which tools are off by default and chosen ones are enabled by name. In the Go SDK both settings sit on `BetaMCPToolsetParam`:

```go
{OfMCPToolset: &anthropic.BetaMCPToolsetParam{
    MCPServerName: "my-server",
    DefaultConfig: anthropic.BetaMCPToolDefaultConfigParam{Enabled: anthropic.Bool(false)},
    Configs: map[string]anthropic.BetaMCPToolConfigParam{
        "search_tickets": {Enabled: anthropic.Bool(true)},
    },
}},
```

`DefaultConfig` disables the tools by default, and `Configs` enables `search_tickets`. The request still needs an `MCPServers` entry named `my-server`, and it goes through `client.Beta.Messages.New` with `anthropic.AnthropicBetaMCPClient2025_11_20` in `Betas`.